One branch of code handles every declined message in a home-electrics advice app: show an apology and stop. The developer suspects that some cases deserve different treatment, yet has no principled way to sort them, and matching keywords in the user's question has proved clumsy.

The sorting key on Claude Platform is the refusal category. Anthropic gives its guidance for handling a refusal (a request that a Claude model declined) per category value, so the category tells the developer which advice applies.

The procedure is short. Take the category value of the refusal, find that value in Anthropic's "Refusal categories" reference, and follow the handling described for it. The same reference says what each value covers and which models return it. The app's single branch then becomes one branch per value. Where a branch sends the request on to another model, the "Fallback models" reference says which models can take over.